**When a behaviour change lands in the Python SDK**

A change in behaviour made in the Anthropic SDK for Python is not meant to stay in that SDK alone. The pull request rules in CLAUDE.md, the contributor guide of anthropics/anthropic-sdk-python, begin this instruction with "Port behaviour changes to the other SDKs". The instruction has a second half about references: the pull requests that do the porting are to be linked. The guide calls them the sibling PRs.